**Reference card: context editing identifiers in the Claude API**

Context editing removes stale tool results and thinking blocks from a transcript as a long-running agent piles up turns. It suits the case where old tool outputs no longer matter and the transcript should stay lean with its conversation structure intact.

**Status and access.** The feature is in beta. Calls go through `client.beta.messages.*` with the beta `context-management-2025-06-27`, and the settings live in `context_management.edits`.

**Strategy types.**

| Type | What it clears |
|---|---|
| `clear_tool_uses_20250919` | old tool results |
| `clear_tool_uses_20250919` with `clear_tool_inputs: true` | old tool results and the `tool_use` params |
| `clear_thinking_20251015` | thinking blocks |

This request fragment clears old results along with the params of the calls:

```json
{
  "context_management": {
    "edits": [
      {"type": "clear_tool_uses_20250919", "clear_tool_inputs": true}
    ]
  }
}
```

**A neighboring feature.** Compaction, which summarizes, has identifiers of its own, and neither strategy above is a compaction type.

| Feature | Types | Beta |
|---|---|---|
| Context editing | `clear_tool_uses_20250919`, `clear_thinking_20251015` | `context-management-2025-06-27` |
| Compaction | `compact_20260112` | `compact-2026-01-12` |

**Model caveat.** Claude Opus 5.6 and Claude Sonnet 5.6 aren't warned before tool results are cleared. Test that they store what they need in memory soon enough, or put the tool in `exclude_tools`.